Local MCP servers, the servers you add under **Settings > Developer** in Claude Desktop, go into an export zip file only if your Claude for Government organization allows them. If they're missing after an import and the import's last screen doesn't mention them, the likely cause is that your organization didn't allow them when you exported. Once your administrator allows them, restart Claude Desktop on both computers, export again, and import the new zip file.